No unsuffixed or `:master` scope is given for any Zoom Team Chat legal hold endpoint; `:admin` is the sole form shown in the Zoom plugin's granular OAuth scopes reference, kept in Anthropic's knowledge-work-plugins repository. The four operations on legal hold matters map to scopes as follows.

| Endpoint | Scope |
|---|---|
| Add a legal hold matter | `team_chat:write:legal_hold_matter:admin` |
| Update legal hold matter | `team_chat:update:legal_hold_matter:admin` |
| Delete legal hold matters | `team_chat:delete:legal_hold_matter:admin` |
| List legal hold matters | `team_chat:read:list_legal_hold_matters:admin` |